Kenji, an analyst who codes on the side, has a demo on Friday. He wants to show finance and marketing what an interactive panel inside an AI chat could do for them, and he has no time to build one from a blank file.

MCP Apps are interactive HTML interfaces that Model Context Protocol (MCP) servers return for display in the conversation. The `modelcontextprotocol/ext-apps` GitHub repository includes ready-to-run examples in its examples directory, among them:

- 3D and visualization: `map-server` (CesiumJS globe), `threejs-server` (Three.js scenes), `shadertoy-server` (shader effects)
- Data exploration: `cohort-heatmap-server`, `customer-segmentation-server`, `wiki-explorer-server`
- Business applications: `scenario-modeler-server`, `budget-allocator-server`

For finance, Kenji picks the two business examples. For marketing, he picks `cohort-heatmap-server` and `customer-segmentation-server`. He should run the demo in a client that supports MCP Apps, because host support varies by client.